A data engineer wrote a small database helper that starts as a command on his laptop and gives Claude Code extra tools over MCP. It worked until his company rolled out new managed settings, the policy administrators own. The hosted deployment servers still connect, but his helper doesn't. The policy reads:

```json
{
  "allowManagedMcpServersOnly": true,
  "allowedMcpServers": [
    { "serverUrl": "https://deploy.example.com/*" }
  ]
}
```

`allowedMcpServers` is the allowlist of approved MCP servers, and here it names them by URL through `serverUrl`. When every entry in the list is a URL, local MCP servers that run as a command on the engineer's machine are blocked. His helper is that kind of server.

Adding an allowlist to his own settings won't help, because `allowManagedMcpServersOnly` makes the managed list the only one that applies. The list belongs to the platform team.